A cooking-class companion runs on Claude Sonnet 5 through Amazon Bedrock. When a class moves from prep work to plating, the developer wants to drop new instructions into the running conversation at that point.

The feature for that is mid-conversation system messages, which are `role: "system"` messages placed inside `messages`. On the `bedrock-runtime` endpoint they work through the InvokeModel API on select models only, and Claude Sonnet 5 is not among them.

Two routes remain. The app can stay on Claude Sonnet 5 and put its instructions in the top-level `system` field, including the plating guidance. Alternatively, it can migrate to a model listed as supporting mid-conversation system messages for Amazon Bedrock (`bedrock-runtime`) and send the request through InvokeModel. The same choice applies to any other model that lacks the feature on this endpoint.